A developer of a construction-estimating tool has built a page that contractors should land on after agreeing to pay for their own AI usage. She can't see how Anthropic would know to send the browser there, or how it would recognize her product at all.

The answer is an OAuth app, the product's registration with Anthropic for Linked billing (in beta on the Claude API, it lets customers pay through their own Claude organization). The app ties a client ID to a redirect URI. The redirect URI is the address in the product that receives the browser once a customer approves.

With the Admin role, she opens the OAuth apps page of the Claude Console at https://platform.claude.com/customers/oauth-apps, clicks **Create**, and enters the app's name and her landing address. That address has to follow the redirect URI rules.